**Telling a wrong answer from an unreachable webhook endpoint (MCP Events)**

A webhook verification handshake can fail in two ways: the callback endpoint responds without echoing the challenge nonce, or the MCP server never gets through to it. The MCP Events extension (SEP-3415, Final, created 2026-10-05) reports both cases with one error type and separates them by reason. When the network path is the problem, the reason is `connection_refused`, `timeout` or `tls_error`, whichever applies. When the endpoint answered but the echo was missing, the reason is `challenge_failed`. The client reads the category from `data.reason` on the error, which is named `CallbackEndpointError`.